Rafael's company runs Claude Code through Amazon Bedrock, on a version older than v2.1.347. He wants one hard database migration handled with much deeper reasoning, but the magic word that friends elsewhere use doesn't lift his turn to a higher level.

That word is `ultrathink`, and it can't always raise a turn to `xhigh` effort. One such case is Claude Code before v2.1.347 on Amazon Bedrock, Google Cloud's Agent Platform, or a Claude apps gateway. The fix is to set the effort level, which controls how much Claude reasons, to `xhigh` directly. To do so for a single session, Rafael launches with:

```
claude --effort xhigh
```

Typing `/effort xhigh` in an interactive session also works, and it saves the level as his default for that model. The model must support `xhigh`: Fable models, Opus 4.7 and later, Sonnet 5 and later, or Haiku 5.5.